**What should an internal escalation note look like under the /draft-response skill?**

The `/draft-response` skill in Anthropic's customer-support plugin gives this format:

```
ESCALATION: [Customer Name] — [One-line summary]

Urgency: [Critical / High / Medium]
Customer impact: [What's broken for them]
History: [Brief background — 2-3 sentences]
What I've tried: [Actions taken so far]
What I need: [Specific help or decision needed]
Deadline: [When this needs to be resolved by]
```

A header line names the customer and sums up the problem, and six fields follow. Urgency has three levels: Critical, High or Medium. History is kept to 2-3 sentences of background. "What I need" states the specific help or decision you are asking for, and Deadline says when the matter must be resolved.